**RailCore shows a "Verified" label in the Claude marketplace. That means Anthropic confirmed who the developer is, right?**

That's right. The RailCore plugin, which provides live Indian Railways answers in Claude, has the developer tier Verified, and Verified plugins come from developers whose identity Anthropic has verified. The label as described concerns the identity of the developer, which for this plugin is RailCore. If you are browsing the Claude marketplace by category, the RailCore plugin is listed under two of them, Travel and Trips.